**Timeline: when one afternoon's request becomes visible in Claude's legacy reports**

This walk-through follows a single API call through the legacy Usage and Cost API for Claude Console organizations. All times are UTC, and a bucket is the interval (`1m`, `1h` or `1d`) into which data is summed.

**14:20.** The request to Claude completes.

**14:25.** A query to `/v1/organizations/usage_report/messages` with `bucket_width=1m` can return the 14:20 bucket, since that minute has ended. The bucket may be empty or partial, as any bucket closed within roughly the last 30 minutes can be.

**About 14:50.** The usage has typically arrived by now. Thirty minutes is the usual delay, and it can run longer.

**14:55.** With `bucket_width=1h`, the 14:00 hour is still absent. The API withholds a bucket until it ends.

**15:00.** The hourly bucket becomes eligible to be returned, though requests from its final half hour may not be counted yet.

**00:00 the next day.** The day can now appear in `/v1/organizations/cost_report`, which has `1d` buckets only. As the most recent day, it can still be incomplete.

Querying more often shortens none of these waits. Sustained polling is supported at one request per minute, faster calls are acceptable in short bursts such as paging through a download, and a frequently refreshed dashboard should cache what it fetched.

These delays affect anything built on the data, including budget monitoring with alerts on spending thresholds and daily usage reports. The Claude Cookbook (platform.claude.com/cookbook) has detailed implementations of both.